Claude Haiku 4.5 accepts text and images and produces text. Its context window is 200K tokens, and its max output, meaning the limit on the synchronous Messages API, is 64K tokens. The current models are larger on both counts: Claude Fable 5.2, Claude Opus 5.6, Claude Sonnet 5.6 and Claude Haiku 5.5 each provide 1M tokens of context and 128K tokens of max output.